**Fetching a memory store's versions from the shell with an API key**

A developer who holds an Anthropic API key and wants the recorded changes of a memory store from a terminal passes that key after the word `Bearer` in an `Authorization` header. With no query parameters, the command below returns the first page of versions, newest first, with a default limit of 20. The Claude API operation that it calls is the beta List Memory Versions endpoint.

```bash
curl https://api.anthropic.com/v1/memory_stores/$MEMORY_STORE_ID/memory_versions \
    -H 'anthropic-version: 2026-10-21' \
    -H 'anthropic-beta: agent-memory-2026-07-22' \
    -H "Authorization: Bearer $ANTHROPIC_API_KEY"
```